A staff accountant at a small practice has a folder of receipts that need to sit alongside the expenses they back up. Afterward she has to copy the client's numbers into the report layout her firm always uses, which has its own structure.

Meridian Connector for QuickBooks, listed among the Claude marketplace plugins, covers both chores. It can upload receipts and supporting files and attach them to QuickBooks transactions, so each document ends up linked to the record it supports in QuickBooks Online. The listing also says it can automatically fill in a firm-specific reporting template, meaning the practice's own report format. She can ask Claude to attach each receipt to its transaction and then complete the firm's template.